At an engineering company, a technical writer using Claude for Word gets 403 Forbidden on each request. The platform administrator knows the Claude for M365 add-ins call the company's Microsoft Foundry resource directly, the connection path named Foundry direct.

A 403, also shown as "Access denied," means the token is valid but lacks the right permissions. For Foundry, the administrator checks the resource's networking rules, or confirms that the API key belongs to the right resource.

Foundry direct also supports keyless sign-in, in which the add-in authenticates with each user's Microsoft Entra ID token instead of the resource API key. If the company deployed that path, the administrator confirms that the writer holds the Cognitive Services User role on the resource.